A Safety Case response is one request that tells Anthropic what an organization found after investigating the case. In the Safety Cases API (beta), it is due within 7 calendar days of the Safety Case's `created_at` timestamp. Sending it closes the Safety Case, and a closed case doesn't accept a changed answer, so the request belongs at the end of the investigation.